**Update Service Account (Claude API, beta)**

Update Service Account is the Claude API endpoint that edits an existing service account, which is a named non-human identity inside an organization. It uses the POST method, and its single path parameter, `service_account_id`, is a string holding the ID of the account to change.

```
POST /v1/organizations/service_accounts/{service_account_id}
```

Calls need an OAuth access token with the `org:admin` scope, because the endpoint does not accept Admin API keys.